**Need Claude Sonnet 5.5 to stop reasoning before it replies. What's the setting, and what's the catch?**

On the Messages API, send `claude-sonnet-5-5` a `thinking.type` of `"between_tools"`. In the Python SDK it looks like this:

```python
model="claude-sonnet-5-5",
thinking={"type": "between_tools"},
```

There are two catches. First, Claude Sonnet 5.5 allows this only when effort is `high` or lower. Second, the value removes the up-front thinking, meaning the reasoning that comes before the first answer or tool call, but it doesn't remove every thinking block. Progress updates still arrive as thinking blocks, so code that reads the response content should be ready to encounter that block type.